Mei, a freelance developer, built a booking MCP server for a yoga studio and is testing it as a custom connector in Claude. She registered the bare hostname in Microsoft Entra ID, later tried the full address with a slash at the end, and still gets `AADSTS9010010` at sign-in.

Entra compares the `resource` value Claude sends against the Application ID URIs on the API's app registration, and Claude sends the MCP server URL with its path. Under **Expose an API**, Mei adds the URL as an additional Application ID URI that matches exactly, including the path, without a trailing slash:

```
https://your-server.example.com/mcp
```

If that domain isn't verified in her tenant, Entra by default rejects the URL while the registration issues v1.0 access tokens, so she has to deal with the token version or an alternative first.